How long should a pipeline expect to wait after submitting a group of Claude requests for asynchronous processing? Usually under an hour, and at most a day. A schedule built around the 24-hour maximum covers the slow case, even though most batches are complete within 1 hour. Those timings apply to batches created through the Claude Message Batches API at `POST /v1/messages/batches`.